Capping what one team member spends on Claude Enterprise is done in the Spending defaults section, "By member" tab; capping an RBAC group is done under "By group"; and the global monthly ceiling covering every seat and all usage is set at the organization level. An Owner or the Primary Owner sets each of them, and no user can go past the organization's limits. Claude Console uses a different structure, with org and workspace limits and per-developer limits in Claude Code workspaces. The cascading Organization → Group → Individual system is Claude Enterprise's spend limits feature.